Logical errors, gaps in attention and inappropriate reasoning are problems in the route an AI took to its answer. Finding them requires looking at how the output was reached and not only at the finished result. The AI Fluency framework calls this kind of assessment Process Discernment, and Claude Academy's AI Fluency Framework Foundations course teaches it alongside Product Discernment and Performance Discernment.